A marketing operations engineer keeps an internal inventory of everything his team adds to Claude. For a search and competitor data add-on, he needs the exact number and names of the tools it brings.

The Semrush plugin in the Claude marketplace provides 14 tools, which its listing names as follows:

```
execute_report
get_report_schema
audience_research
backlinks_research
competitors_research
domain_overview
keyword_research
organic_research
paid_search_research
position_tracking
projects
shopping_research
site_audit
traffic_overview
```

Two of the names refer to reports: `execute_report` and `get_report_schema`. Seven end in `_research`, for audience, backlinks, competitors, keyword, organic, paid search and shopping. Two end in `_overview`, namely `domain_overview` and `traffic_overview`. The remaining three are `position_tracking`, `projects` and `site_audit`. He also notes how his colleagues will work with the plugin: according to the listing, it is used in natural language, so a user asks a question and gets a structured answer built on real data.